An operations manager skipped part of the plant's setup, so the standard quality clause set that the `onboarding` skill normally gathers is missing, and nobody can locate the plant's own RFQ template either. He asks Claude to fill in the usual clauses. The supplier-quote-request skill in the Claude for Manufacturing plugin (anthropics/claude-plugins-official) tells Claude not to assemble a plausible list from what plants usually require. Claude lists the clauses found on the current part record and flags the whole set as unverified. For the missing template, Claude uses a neutral package structure that covers every section of the supplier RFQ package, and it flags that the controlled template was unavailable.